"SyntaxError: redeclaration of non-configurable global property" is the error that a Zoom App hits when it loads the Zoom Apps SDK from the CDN (`https://appssdk.zoom.us/sdk.js`) and then declares its own `zoomSdk` variable. The `zoom-apps-sdk` skill in the partner-built Zoom plugin shows the mistake and its correction, which is to pick another name:

```javascript
// WRONG - causes SyntaxError in Zoom's embedded browser
let zoomSdk = null;
zoomSdk = window.zoomSdk;

// CORRECT - use different variable name
let sdk = window.zoomSdk;
```

The clash happens because the CDN script has already defined the global `window.zoomSdk`.